To turn accumulated usage data into systematic model improvements, a startup founder can ask Claude to pick out the three highest-signal behavioral patterns in the product's interaction data and design a feedback loop for each one. The input is a summary describing which data the company has been gathering, over what period, and what it knows about user engagement over time. Anthropic suggests this exercise in the Scale stage chapter of its guide "The Founder's Playbook: Building an AI-Native Startup."